Blocking any filename that starts with `..` was the quick fix in a configuration generator for small offices, where Claude Opus 5.6 chooses where each file goes. The developer also confirms that `path` is a string and considers the matter closed.

Neither step is enough. On the Claude API, a `path` in a tool input is untrusted model output, and schema validation alone does not check where it points. It can leave the project through `..`, an absolute path or a symlink. In Python, resolve the path against a fixed root and reject whatever lands outside, before any write:

```python
from pathlib import Path

ROOT = Path.cwd().resolve()

args = block.input  # already validated against the schema
target = (ROOT / args["path"]).resolve()
if not target.is_relative_to(ROOT):
    ...  # do not write; answer with an error tool_result
```

Here `block` is a `tool_use` block from the final message of `client.messages.stream(...)`, and `ROOT` is the resolved working directory.